Every time a research assistant drops a chart onto a slide, it lands small, and after he stretches it the legend crowds the bars. He wants a routine he can repeat. The pitch-deck skill of the Pitch Agent plugin, found in Anthropic's anthropics/financial-services repository, lays out a five-step sizing workflow for charts and tables in its formatting standards.

Step one comes before any pasting: identify the dimensions of the target area. Step two is to paste the chart or table. Step three is to resize it immediately so that it fills the target area. Step four is to verify that all text remains readable. Step five is to adjust internal elements if needed, such as the legend position and the axis labels. His crowded legend is a step-five problem, handled once the overall size is settled and readability has been checked.